**Security review question: how far does a wildcard repo entry in a Claude Tag Bundle reach, now and over time?**

Treat it as write access with a scope that can grow. A wildcard entry is `owner/*` on github.com or `host/owner/*` on a GitHub Enterprise host, where `owner` is a GitHub organization. Only the Bundle's write access list, `repositories`, accepts it; the read-only list can't.

Today the entry names every repository that the GitHub App reaches in that organization. It isn't frozen at that set: when the App comes to reach more repositories there later, the same entry covers them. If the review calls for a fixed set, list individual repositories instead. These rules come from the Claude Tag API, a beta for Claude Enterprise organizations only.